`SpendLimitIncreaseRequestActor` and `SpendLimitIncreaseRequestResolvedBy` are two Claude API types that identify the parties to a spend limit increase request. The first records who submitted the request, and the second records who approved or denied it. Both are unions of the same two variants:

```
SpendLimitIncreaseRequestActor = SpendLimitUserActor or SpendLimitScopedAPIKeyActor
SpendLimitIncreaseRequestResolvedBy = SpendLimitUserActor or SpendLimitScopedAPIKeyActor
```